Olu administers developer laptops for an agency and wants a weekly count of how often Claude Code's actions are approved or turned down, broken out by tool.

The OpenTelemetry event `claude_code.tool_decision` provides the data. Claude Code logs it when a tool permission decision is made. Its `tool_name` attribute names the tool, for example "Read", "Edit", "Write" or "NotebookEdit", and `decision` is either `"accept"` or `"reject"`. Events travel over the logs protocol, so Olu needs `CLAUDE_CODE_ENABLE_TELEMETRY=1` and a logs exporter such as `OTEL_LOGS_EXPORTER=otlp`.

One gap affects his totals. Most Read, Write and Edit calls that a `Read` or `Edit` deny rule refuses don't send this event. Claude Code still refuses those calls, so the rules are working, but his count of `"reject"` decisions will leave most of them out.